**Where to define a team's features, admin access, connectors and models**

A team in a Claude Enterprise organization may need its own features, some delegated administration, limits on connectors and a particular default model. All four are configured on one custom role, each on a separate tab: features on Capabilities, delegated administration on Permissions, connector access on Connectors, and model access plus the default model on Models. To reach these tabs, open Organization settings > Roles, click "Add role" and give the role a name. Click "Save" when done, then repeat the process for every other planned role.